**What Claude Platform on AWS receives during the Manual mode review**

Claude Platform on AWS, which Anthropic operates, receives a description of the session with each request from a Claude tab session in **Manual** mode in Claude Desktop 19.39161.1 or later. Such sessions ask the inference provider to review Claude's shell commands and sub-agents, and the description includes details such as folder paths and a user name. With this provider, users' conversations are sent to Anthropic.